**A colleague used Claude Code all day on her Max plan, and the Claude Code Analytics API has nothing for her. Shouldn't she be under `customer_type: "subscription"`?**

No. The `customer_type` dimension takes two values, `api` and `subscription`, but neither widens the scope of the report. Under both, records cover only usage authenticated against your Claude Console organization.

Signing in to Claude Code with a Claude subscription plan such as Pro, Max, Team or Enterprise attributes the usage to that person's claude.ai organization, and this API doesn't return it. Her absence is therefore expected. For Claude Enterprise organizations, Claude Code activity by claude.ai users is reported through a different API, the Claude Enterprise Analytics API, which takes an Analytics API key rather than an Admin API key.